**Three parts of a Claude inference profile ID**

The inference profile ID is how a request to Amazon Bedrock's `bedrock-runtime` endpoint names a Claude model. It has three parts in order: a routing prefix, a period, and the base model ID.

```text
global.anthropic.claude-opus-5-6
```

Here `global` is the prefix and `anthropic.claude-opus-5-6` is the base ID of Claude Opus 5.6. Leaving the prefix off fails in most AWS regions, with an HTTP 400 error stating that on-demand throughput isn't supported for that model ID.